**Timeline: what happens to one session's files on Docker Compose over ten days**

This example follows a session of self-hosted Claude Managed Agents on a Docker Compose stack with default idle settings. The session has one Git repository attached and its own volume at `/workspace`, where the agent keeps its files.

| When | Event |
| --- | --- |
| Monday 09:00 | The agent writes `notes.md` in `/workspace`, and the turn ends. |
| Monday 09:01 | The sandbox stops. `CMA_SANDBOX_MAX_IDLE` sets how long it runs after a turn, 1 minute by default. |
| Wednesday | A new message arrives. The next sandbox finds `notes.md`. This is the last turn for now. |
| The following Wednesday | The session has been idle for 7 days with no tool call waiting, so the stack removes the volume and every file in it. |
| Thursday | The session continues. It receives a new clone of the repository, and `notes.md` is gone. |

Setting a longer period in `.env` would have kept the idle session's volume. The value is given in days or hours:

```
CMA_SANDBOX_WORKSPACE_KEEP=30d
```

Other endings follow other clocks. An archived session loses its volume within about 1 hour and a deleted one within about 2 hours. A session that ended by a failure keeps it until 7 days after its last turn, and archiving does not shorten that. Had Wednesday's turn paused on a tool call that your client or a worker must answer, the volume would have stayed for the whole wait, however long.